**What should my prompt say so a generated report reliably leaves Claude's code execution sandbox? Doesn't the tool handle that already?**

Partly. The tool's description already instructs Claude to share files by copying them into `$OUTPUT_DIR`, the directory whose top-level files are captured when a shell command finishes. What Claude lacks is confirmation: the `content` list of captured file IDs goes to your application, and Claude doesn't receive it.

When your app depends on the file, prompt Claude to copy it and list the directory within one command:

```bash
python /tmp/make_report.py && cp /tmp/report.pdf "$OUTPUT_DIR/" && ls "$OUTPUT_DIR"
```

The `ls` output then confirms the capture. Keeping it to a single command matters because each `bash_code_execution` call gets a new, empty `$OUTPUT_DIR`, so a listing in a later call would show a different directory.